**`workflow_run_open`: three requests that can return it**

`"workflow_run_open"` appears in `error.details.error_code` on 400 responses from Claude Managed Agents (beta) while a workflow run (an execution of an agent-written program that runs many agents) is open. Updating the session's `agent` returns it while any run is open, paused ones included. Archiving a thread of an open run, running or idle, returns it unless the server, which archives run threads itself, already did so. Archiving or deleting the session might return it, whatever the session's status, or might succeed.